The `finally` block in the "Run the build" cell of the knowledge-wiki quickstart (anthropics/claude-quickstarts, `managed-agents/knowledge-wiki`) handles cleanup when the Jupyter kernel is interrupted. It works in order: it asks the agent to stop the run, waits until the run has ended, then saves the run records and archives the Managed Agents session. The wiki itself lives in a Managed Agents memory store as plain markdown, and that store keeps whatever had been written before the interruption.